Claude Haiku 3.5 and Claude Haiku 3 are starting models with a longer route to Claude Haiku 5.5. Their Messages API code takes on every change that Claude Haiku 4.5 code makes, then several more: `code_execution_20250522` moves to `code_execution_20250825` or later, the text editor tool moves to `text_editor_20250728`, the `refusal` and `model_context_window_exceeded` stop reasons get handled, and prompts get a review.